A woman who runs an online furniture shop pays for ads every month, and she can see that many visitors arrive and leave without buying. She wants to know at which points they drop away and which of those points matters most in money.

Anry, a plugin in the Claude marketplace made by Flowganise Pty Ltd, is built for that question. Its listing says it connects Claude to a user's website and ads, so that Claude can say where customers are being lost, what each leak costs and what to change. The answers are drawn, in the listing's words, "from what actually happened."

To use it, she opens the Anry page at claude.com/marketplace/plugins/anry and chooses Add to Claude. She also installs Anry's tag on her site, which records the visitor sessions that the plugin reads, and she discloses that tag to her visitors.